An associate preparing a note for a partner needs more than a confident sentence about a pay rule. The partner will want the exact provision and whether it is still in force.

Under its "Research before answering" rule, the wage-hour-qa skill in Anthropic's employment-legal plugin (anthropics/claude-for-legal) tells Claude to identify the currently operative rule for the jurisdiction and question. Claude cites the controlling primary source, which may be a statute, regulation, wage order or case, with a pinpoint cite. It notes the effective date and whether the rule has been recently amended, indexed or is in litigation. The rule is then stated in one paragraph tied to the cite.

If Claude is uncertain or cannot verify the current state of the law, it is to say so and flag the point for attorney verification rather than state a rule it has not confirmed.